**Q: C# MCP client, empty folder. Which commands and which packages?**

Create a console project named `QuickstartClient`, move into it, and add four packages:

```bash
dotnet new console -n QuickstartClient
cd QuickstartClient

dotnet add package ModelContextProtocol
dotnet add package Anthropic
dotnet add package Microsoft.Extensions.Hosting
dotnet add package Microsoft.Extensions.AI
```

These are the dependencies that the Model Context Protocol (MCP) client tutorial for C# requires on .NET 10.0 or higher. The finished program uses `McpClient` to connect to an MCP server, `AnthropicClient` to reach Claude, `Host.CreateApplicationBuilder` to load configuration, and the `IChatClient` interface from Microsoft.Extensions.AI as its chat client. All of the client code goes into the project's `Program.cs` file.